Destroying or replacing an agent credential vault in Terraform deletes the vault, so by default the public beta Anthropic Terraform provider has Terraform refuse to do either. Anyone who does want the vault gone or replaced must first apply a change that turns the guard off. The guard is the `deletion_protection` argument of `anthropic_beta_vault`, which starts as `true` and has to be applied as `false` beforehand.